Step 7, Synthesis and Writing, of Task 1 in Anthropic's initiating-coverage skill (financial-services repository) gives the company research document nine numbered sections, each with a word target:

1. Company Overview (800-1,200)
2. Company History (800-1,200)
3. Management Team (1,000-1,400)
4. Products & Services (700-1,000)
5. Customers & Go-to-Market (500-700)
6. Industry Overview (800-1,200)
7. Competitive Landscape (700-1,000)
8. Market Opportunity (500-700)
9. Risk Assessment (600-900)